Aptus.AI - NextOS, a plugin in the Claude marketplace that brings the Aptus.AI legal platform into an AI assistant, provides three tools. Their names are `find_legal_sources`, `get_court_ruling` and `get_legal_source_provisions`. The plugin's current purpose is legal research: reporting what laws, regulations, supervisory documents and court rulings provide on a user's point.